A department head at a media company sets one monthly limit for her 20-person mobile team and asks whether one heavy user could drain it for everybody else. With the Claude apps gateway, the self-hosted service that sits between Claude Code and Claude on Google Cloud, the answer is no. Group and organization caps are per-developer defaults that each member inherits, not a shared pool. Each of her 20 developers receives the cap individually, so she should choose a figure suited to one person rather than to the whole team. Administrators can set these spend caps per user, per identity provider (IdP) group or organization-wide, and each cap can run by day, week or month.